Because the team calls its model relay "the HTTPS proxy," a developer at a parcel-locker company names the variable for the relay's key `HTTPS_PROXY`. The server chart turns the name down while the developer is deploying a pickup-reminder agent on self-hosted Claude Managed Agents in Kubernetes.

Two rules govern the name there. It takes capital letters, digits, and underscores. It also can't be a name that the server chart or the server uses for another purpose, and `HTTPS_PROXY` is one of those. `LLM_GATEWAY_KEY` meets both rules:

```yaml
inference:
  credentials:
    supplier: env
    env: { var: LLM_GATEWAY_KEY }
```

The key is then stored under that same name in the `cma-server-upstream` Secret, before `helm install` or `helm upgrade`. That Secret has another name when `earlierNames: true` is in the server values file.